Marta writes a weekly internal digest for a media company, sorting vendor announcements so that each one reaches the right colleagues. One item concerns keeping AI agent definitions in repository files, and she has to decide who should see it and what kind of account it relates to.

Anthropic's changelog labels the item for her. The September 3, 2026 entry "Manage agents as code with ant apply" carries three labels:

- Surface: CLI
- Department: Engineering
- Account type: API

CLI stands for command-line interface, which matches the feature: `ant apply` is a command added in version 1.30.0 of the ant CLI. A developer describes agents, environments, skills, memory stores, and deployments in files, runs `ant apply`, and approves the plan that it prints. Going by the labels, Marta files the item in the engineering part of her digest and marks it as listed for the API account type.